The `entity` object describes the attestation when an Anthropic Compliance API `org_security_control_attestation_updated` activity is mapped to the Open Cybersecurity Schema Framework (OCSF) 1.6.0. `entity.type_id` is `99` (Other) and `entity.type` is `Security control attestation`. Copy unchanged `control` to `entity.uid`, `status` (the attestation's value) to `entity.data.status`, and `review_date` (its end date) to `entity.data.review_date`. The value before the change, `previous_status`, goes outside the object, in `unmapped.previous_status`.

```json
{
  "entity": {
    "type_id": 99,
    "type": "Security control attestation",
    "uid": "mdm_chat_required_organization",
    "data": { "status": "completed" }
  }
}
```